The thinking text returned by the Claude Messages API may be a summary that is shorter than the raw reasoning the model produced. To see how much of the billed output went to that reasoning, a developer reads `thinking_tokens` inside `usage.output_tokens_details`. The figure never exceeds `output_tokens`, and `output_tokens - thinking_tokens` approximates the non-reasoning output. This breakdown exists for observability only. Billing uses `usage.output_tokens`, which already includes the reasoning tokens and is the authoritative total.